Code that writes the opening of an assistant message for the model to continue relies on a technique called prefilling. That technique is unsupported on the model Anthropic released on February 5, 2026 for long-horizon work and complex agentic tasks. Developers moving such code to that model, Claude Opus 4.6, cannot depend on prefilled assistant messages there.